A developer at a logistics startup finds what looks like a bug in one of the templates in Anthropic's On-Call Kit. He also has an idea for a new feature. His plan is to file an issue, open a pull request, and wait for the maintainers before rolling the kit out.

Waiting is a poor plan here. The README of anthropics/oncall-kit states that the project is provided AS IS and that issues and pull requests are not monitored. For that reason, it says, fixes for bugs and implementation of feature requests cannot be guaranteed. The repository is also labeled a reference implementation that is not maintained and not accepting contributions.

His practical route is his own fork. Once forked, the kit becomes his team's code, so the template fix and the new feature can be made and reviewed there.